A periodic review of `CLAUDE.md` is recommended for Claude Code users every few weeks. The review consists of reading the whole file and deleting two kinds of notes: those that are no longer true, and those whose purpose the user cannot remember. Stale notes are worse than missing ones because they actively misdirect Claude, and `CLAUDE.md` is prepended to every turn of a session.